To rank the plugins that its internal tools fetch most often, a comic-book distributor plans to count read events in the organization's activity history. The counts come back almost empty.

The Compliance API Activity Feed is not a log of Plugins API reads. In a Claude Enterprise organization, exactly one read is recorded: downloading the archive of a member-owned plugin, through `GET /v1/organizations/plugins/{plugin_id}/versions/{version}/content`. It appears as `claude_plugin_archive_accessed`. Listing plugins, looking up versions, and downloading an organization-owned plugin's files leave no event.

Even the recorded case cannot support an exact count, because a record of the download is not guaranteed. The distributor's tools should tally their own requests. If the real question is which plugins and skills members use, and how often, the Analytics APIs report that.